**JetBrains Marketplace and the Claude Code plugin**

The JetBrains Marketplace is where the Claude Code plugin for JetBrains IDEs is obtained. Install the plugin from its listing at https://plugins.jetbrains.com/plugin/27310-claude-code-beta- and then restart the IDE. The Marketplace is third-party software: Anthropic doesn't endorse, maintain or audit it. Anthropic's role is to submit the Claude Code plugin for publication there. The plugin also needs the Claude Code CLI, which is installed separately.